Two long identifiers sit in a terminal belonging to the developer of a museum audio-guide generator. One is Anthropic's client ID, and the other came back from a command run earlier. He needs to know which one names the recipient of the permission on his Azure key.

In the role assignment for a Claude customer-managed encryption key (CMEK) on Azure Key Vault, the recipient is the service principal's object ID. That value is the `id` field printed when you create the service principal:

```bash
az ad sp create --id 8635ae1a-3e5d-44e8-a4ed-e0f614466f87
```

Pass that `id` to `--assignee-object-id`, and set the principal type to `ServicePrincipal`:

```bash
VAULT_ID=$(az keyvault show --name <your-vault-name> --query id -o tsv)

az role assignment create \
  --role "Key Vault Crypto Service Encryption User" \
  --assignee-object-id <sp-object-id> \
  --assignee-principal-type ServicePrincipal \
  --scope "${VAULT_ID}/keys/<your-key-name>"
```

If creation exits with an "already exists" error, `az ad sp show --id 8635ae1a-3e5d-44e8-a4ed-e0f614466f87 --query id -o tsv` prints the `id`.